File type support in the Claude API `document` block, which carries material for citations, leaves out formats such as .docx and .xlsx. The remedy for those is to convert the file to plain text and include the resulting content directly in the message content. A second rule covers files that hold plain text already, for example .csv and .md. These can also be uploaded, with `text/plain` given explicitly as the content type.